**Q: I've never added a connector before. Could you walk me through hooking QuickDesign up to claude.ai?**

You add QuickDesign's remote MCP server once as a custom connector. The quickdesign skill describes these steps:

1. Open https://claude.ai, click your profile at the bottom left, then go to **Settings** and **Connectors**.
2. Click **Add custom connector**.
3. Paste this URL:

```
https://app.quickdesign.io/api/mcp
```

4. Leave authentication on **OAuth**, which is the default.
5. Click **Add**.

A popup then takes you through QuickDesign login and consent. Once you allow access, tools whose names match `quickdesign_*` are available from any new chat, and the QuickDesign CLI does not need to be installed.